**Q: We archived a Managed Agents deployment last week. I assumed Terraform's `anthropic_beta_deployment` data source would now show its status as "archived", so I can test for that string?**

A: That test won't match, because `archived` is not a status value. The read-only `status` attribute of the `anthropic_beta_deployment` data source in the Anthropic Terraform provider is the deployment's computed status, and it is either `active` or `paused`. An archived Claude Managed Agents deployment reports `active` with `archived_at` set. Check `archived_at` to detect archiving: it is a String holding the time the deployment was archived, and it is null if the deployment is not archived.